**Claude Fable 5.1 and explicit leave-out instructions**

Claude Fable 5.1 responds well when a prompt spells out what a coding change should exclude. That matters on open-ended feature requests, where the model delivers the requested work and sometimes more: repairs to nearby code, extensions of behavior nobody mentioned, or more committed test files than the change warrants. With Anthropic's instruction on what to leave out, unrequested additions and committed test code both fall substantially, and task success shows no measurable change.